Claude for Manufacturing's root-cause-capa skill distinguishes three states for a pattern check: it came back clean, it found something, or it could not run. Collapsing them misleads, the skill says, so checks that could not run are reported separately. A check that ran and found nothing counts as evidence and belongs in the appendix. The skill's example is that "Failures did not cluster by shift or by operator" is what makes clustering by material lot meaningful.